# Troubleshooting: a research conversation in the Claude apps uses up limits too fast

**Symptom.** You are doing research or analysis with Claude, and your plan's usage runs low before you have an answer. On Pro, Max, Ultra, Team and seat-based Enterprise plans, Settings > Usage shows progress bars for the five-hour session limit and the weekly limits. Verified accounts on the Ultra plan won't see a five-hour session limit.

**Cause 1: the question was never pinned down.** An opening such as "tell me about these sales numbers" is vague and may need clarification. State the research question and your focus areas clearly at the beginning, for example: "Which regions lost repeat customers last year? Focus on pricing changes and delivery times."

**Cause 2: the data arrived in pieces.** Adding a table in one message and a forgotten column in the next multiplies the exchanges. Gather all the relevant data first and provide it in a single, well-structured message.

**Cause 3: the same sources were uploaded again each time.** Reference materials added to a project are cached, and cached portions count less against your limits than new content when you use them again while they remain cached. The payoff rises with reuse: the more often you work with the same content, the more caching helps.

**Cause 4: you returned after a long gap.** Caches expire after a period of inactivity, and the first message back counts the project content in full.

**Other contributors.** Tool usage such as Research or web search, model choice, effort level and the length of the current conversation all affect usage limits too.